A helpdesk agent at a logistics firm gets a ticket from a dispatcher: "I asked for a bigger Claude budget. What happened to it?" The ticket includes the identifier of that ask. The agent wants this one record and has no use for everyone else's.

The Claude API lets her retrieve a single spend limit increase request, meaning a request to raise a cap on metered spend, by its ID. The ID goes into the path in place of `{spend_limit_increase_request_id}`:

```
GET /v1/organizations/spend_limit_increase_requests/{spend_limit_increase_request_id}
```

The path is the same as that of the list endpoint, `GET /v1/organizations/spend_limit_increase_requests`, with the ID added at the end. Because she already knows which request the dispatcher means, she can fetch it directly without searching the list.